**Q: So if I run daily-production-report by itself, it won't touch the Operations dashboard?**

That's right. In the Claude for Manufacturing plugin, only the morning-plant-pulse skill, the overnight chain that joins the exports and computes the morning report, publishes the Operations dashboard. The `daily-production-report` skill run alone keeps offering its page in the conversation, and so does Chain 4, another of the plugin's skill chains. The plugin's stated reason is practical: two dashboards showing the same numbers is how a meeting ends up arguing about which one is right.